`voyage-4-large`, `voyage-4`, and `voyage-4-lite` are latest-generation text embedding models from Voyage AI by MongoDB. `voyage-4-large` delivers the best general-purpose and multilingual retrieval quality. `voyage-4` is also optimized for general-purpose and multilingual retrieval, and it balances quality with efficiency. `voyage-4-lite` is optimized for latency and cost. With the `voyageai` Python package, the `model` argument selects one:

```python
import voyageai

vo = voyageai.Client()
result = vo.embed(["Sample text 1"], model="voyage-4-large", input_type="document")
```